**`/schedule` inside a cloud session**

`/schedule` doesn't work within a Claude Code cloud session. Submitting it there returns an answer that the command isn't available in that environment. Cloud scheduled tasks (research preview) can still be created and managed on the web at claude.ai/code/routines, both in this case and when your CLI sign-in is what blocks the command. The web route requires a Pro, Max, Ultra, Team, or Enterprise account, and your organization's settings and roles have to permit scheduled tasks.